Picture a product that calls Claude behind the scenes, where the people using it have no way to prompt the model or direct what it does. If the company behind that product plans to offer its customers zero data retention (ZDR), its first move is different from that of a company with a promptable offering. It starts by finding out whether it needs the end-customer ZDR terms at all, the terms that promptable offerings must accept before offering ZDR.